An operations analyst has been asked to explain to four department heads what they would actually be installing if they brought their customer records system into Claude. Marketing, sales, revenue and the group that runs business-to-business commerce each want to know whether there is anything in it for them.

He can describe the Salesforce in Claude plugin as two parts that come together. One is the Salesforce MCP Server. The other is a set of prebuilt skills, meaning skills that arrive ready-made with the plugin. Those skills are meant for sales teams, marketing teams, revenue teams and B2B commerce teams, so all four departments are among the intended users. One condition belongs in his summary: the skills that are available depend on the Salesforce licenses the company holds.